Once a process has been reimagined around an agent, the team must settle what triggers the agent, which tools it uses, where decisions fall, how cases escalate, and how the work divides among sub-agents and tools. Anthropic's forward deployed engineers start from the composable patterns set out in "Building effective agents." In their playbook for taking agents to production, this work is Step 03, titled Design the agent architecture.